**Where do the "recommended values" in the security posture results come from? I assumed each organization gets judged against its own baseline.**

All organizations are rated under one profile, the standard profile, and the recommended values in the Compliance API's security posture response (`GET /v1/compliance/organizations/{organization_id}/security_posture`) are that profile's values. So when a control's `status` says its current value meets, equals, exceeds or is looser than the recommendation, the yardstick is the standard profile.

A control shows its recommended value in `desired_state`, as display text whose wording can change. That text is in English apart from values such as the organization's ID, and it is null when there is no recommended value for your organization. The endpoint accepts no query parameters, and sending any returns 400.